**Which proxy environment variables does the MCP tunnel stack need?**

*Out of habit I set `HTTP_PROXY`, `HTTPS_PROXY` and `NO_PROXY` together. Same for a Claude Enterprise MCP tunnel? And should the URL be `https://`?*

Set only `HTTPS_PROXY`, and give it to both the setup component and the tunnel client. Despite the variable's name, the forward proxy's address has to begin with `http://`, as in this Docker Compose `environment` line:

```yaml
HTTPS_PROXY: http://proxy.example.corp:3128
```

Leave `HTTP_PROXY` unset. You can also drop `NO_PROXY`: connections to Anthropic are the only ones that go through the forward proxy, so there's nothing to exclude.